# Design note: a long-running agent on Claude Sonnet 5.6

This note records three decisions for an agent service that calls Claude Sonnet 5.6 through an Anthropic SDK and resends its conversation on every turn.

## The transcript only grows

Earlier messages are never rewritten. Replaying an altered history that still contains thinking blocks makes the Claude API return a 400, `Invalid signature in thinking block ... bound to a different conversation`. For Claude Sonnet 5.6 this holds on every account, as it does for Claude Opus 5.6, Fable 5.2 and Mythos 5.2. Moving to a prior model would not reliably avoid it, since Claude Sonnet 5.5, Opus 5.5, Haiku 5.5, Fable 5.1 and Mythos 5.1 give the same error with preserved thinking.

The service therefore uses these mechanisms in place of edits:

- New instructions arrive as mid-conversation `role: "system"` messages.
- Changes to tools arrive as tool-change messages.
- Reminders meant for one turn are turn-scoped `clear_at` reminders, and the service never deletes them.
- Context is managed with server-side context editing and summary-only compaction.

## Retries stay in the SDK

The Anthropic SDKs already retry 429 rate-limit responses and 5xx server errors automatically, with exponential backoff and a default of `max_retries=2`. The service writes no retry loop of its own and changes `max_retries` when it needs a different count. The signature error is a 400, which is not retryable, so it needs a changed request.

## The key stays out of the repository

An API key written into source code can leak and end in 401 authentication errors. The service reads its key from the `ANTHROPIC_API_KEY` environment variable.